Live supervision of a Claude Managed Agents session, where a person reads along and takes over when needed, is built into the `ant` CLI. You see what has already happened in the session, new activity arrives as the agent produces it, and you can message the agent, interrupt it, or rule on a pending tool call. The session has to exist first, because the tool attaches to it by ID. The command that does this is `ant beta:sessions connect <session-id>`, and it requires CLI version 1.32.0 or newer.